The team behind a construction bidding platform plans to show Claude's summaries of subcontractor agreements. Their review sheet has one column, labeled "Good?", and reviewers fill it in by gut feeling. The lead developer wants a more useful rubric.

Summary quality often lacks objective metrics, so explicit success criteria help. Six are suggested for assessing how well Claude performs legal summarization:

- Factual correctness: the facts, legal concepts and key points are represented accurately.
- Legal precision: terminology and legal references are correct.
- Conciseness: the summary keeps to essential points without losing important details.
- Consistency: structure and approach stay the same across documents.
- Readability: the text is clear and easy to understand.
- Bias and fairness: arguments and positions are depicted fairly.

The developer replaces the single column with six, one for each criterion.